A TypeScript service that wakes a self-hosted Claude Managed Agents worker on the `session.status_run_started` webhook has three jobs. Checking the incoming delivery is done with `client.beta.webhooks.unwrap(body, {headers})`. Emptying the queue falls to the work poller, configured as non-blocking, draining and without automatic stop:

```typescript
client.beta.environments.work.poller({
  environmentId, environmentKey,
  blockMs: null, reclaimOlderThanMs: 2000, drain: true, autoStop: false
})
```

Servicing each claimed `work` item, with its per-session secret passed along, is the role of `handleItem`:

```typescript
client.beta.environments.work.worker({workdir}).handleItem({
  workId, environmentId, sessionId, environmentKey, workSecret: work.secret
})
```